**Q: I already have an app on Bubble. I assume Claude can only start new Bubble apps and can't touch my existing one. Is that right?**

No, it handles both cases. The Bubble MCP, the connection between Claude and your Bubble account, lets Claude either create a new app in that account or connect to an app you already have. From there, you describe the screens and logic you want, and Claude builds them. While it works, Claude shares preview links so that you can watch the app take shape. The Bubble MCP is in beta, according to Bubble's listing in the Claude marketplace.